Devon, an administrator at an engineering firm, wants to poll employees about Claude from inside the product. Before promising this to his director, he needs to know whether his organization qualifies.

The feature is surveys in Claude, which show users short in-product questions and collect the answers for admins. Two conditions decide his case. The first is the plan: surveys are offered in beta for Enterprise plans. The second is encryption: for as long as the feature is in beta, an organization that uses customer-managed encryption keys, abbreviated CMEK, can't use surveys. Anthropic describes CMEK protections as coming soon.

So if Devon's firm is on Enterprise without CMEK, he can go to Analytics > Surveys and build one. If it uses CMEK, surveys stay unavailable to it while the beta lasts, even on an Enterprise plan.